**Q: How do I handle expiry and stop someone from reusing a captured Claude Managed Agents grant?**

Use a time check and a replay check, both before issuing a token. A workload authorization grant (beta) is a short-lived JWT that identifies an agent in Claude Managed Agents.

For time, confirm that the current moment falls between `nbf`, the not-before time, and `exp`, the expiry time. If your server validates `iat`, the signing time, as well, permit a few seconds of clock skew.

For replay, look at `jti`, the grant's unique ID. Confirm that you haven't previously accepted a grant with that same value, and reject the request if you have. This means your authorization server needs a record of the `jti` values it has accepted.